**Decision guide: which optional parts belong in `intervention_metadata.json`**

The clinical-trial-protocol skill in the anthropics/healthcare repository begins by saving details of the device or drug under study (the intervention) to `waypoints/intervention_metadata.json`. Three parts of that file depend on what happened in the conversation, and the skill's initialization step gives Claude a rule for each.

*Did the user's initial prompt contain substantial documentation or detailed information?* If it did, the material goes into `initial_context`, which keeps it for later phases. If the user only answered the core questions briefly, `initial_context` is omitted or set to an empty string.

*Did the user supply a custom protocol template?* The `user_provided_template` object has four fields: `provided` (true or false), `file_path`, `file_name` and `notes`. A user who skipped the upload gets `provided` set to `false`, and both `file_path` and `file_name` are dropped.

*Were any discovery questions asked?* These are the optional clarifying questions of Step 2.6. Their answers go into `discovery_clarifications`, whose possible fields are `phase` (for drugs), `setting`, `mechanism`, `comparator` and `additional_details`. A setting might be hospital, home or ambulatory, and a comparator might be placebo, standard of care or active control. A field appears only if those questions actually clarified it. With no questions asked, the object can be left out or written as `{}`.

Required fields follow a different rule, since the skill tells Claude to validate that they are not empty and to ask clarifying questions when information is incomplete. Its other standing instructions are to collect information in a friendly, conversational way, keep `intervention_id` filesystem-safe (free of spaces and special characters), write clean JSON with proper indentation, and use the terminology that fits a device or a drug.